When several Zoom API calls run in sequence, each one may need different OAuth scopes (the permissions attached to an access token), so every permission should be checked before the chain begins. If a scope is missing, the application should return a clear error message that names the scopes required. The Zoom plugin for Claude, a partner-built plugin in Anthropic's knowledge-work-plugins GitHub repository, recommends both steps in its authorization-patterns reference and calls them "validate upfront" and "fail fast".